**Claude's Explore Page: What It Is and Why Anthropic Built It**

An *artifact* is something a person makes by describing it to Claude. A dashboard and a pricing calculator are typical examples. Artifacts can draw on live data, a user can ask Claude questions inside them, and they can be installed as apps on Mac or Windows. The Anthropic team that builds artifacts holds its weekly meeting in one.

On December 9, 2026, Anthropic announced Explore, a page in the Claude apps for finding artifacts that coworkers have shared. Someone who finds a useful artifact there can use it or make a version of their own instead of starting from scratch. Explore launched in beta on web and desktop.

Anthropic described the problem it addresses this way: something made with Claude at work tends to stay with its maker and whoever received it directly. A person on another team may then end up making the same thing. With Explore, that person can look first and build on the original.

There are two forms of Explore. Companies on Team and Enterprise plans get their own Explore page. A separate public page is open for anyone to browse, although it isn't available in the EU or UK.

In the announcement, Anthropic also described its own sharing habits. Someone posts work in Slack, often before it's done, and says why they made it. Other people try it and ask how it works, and some go off to make their own. Anthropic says a lot of its projects get started like this, and that Claude Code was first a short demo that an engineer posted to get feedback.